A school administrator, Ingrid, wants weekly class reports in one exact layout. She has described the layout in words several times and asks a colleague what else might help.

Anthropic's answer, given when it announced example management in the Anthropic Console on October 14, 2024, is to show examples. According to Anthropic, adding examples to prompts is one of the most effective ways to improve model response quality, especially for getting Claude to precisely follow a specific output format. It names three gains: accuracy, because examples reduce misinterpretation of instructions; consistency, because they ensure the desired output formatting; and performance, because they boost Claude's ability to handle complex tasks. Ingrid can add a few finished reports as input/output pairs in the Console's Workbench, where examples are kept in a structured format.